**Spare budget on a small eval**

When an eval for a Claude app has few cases and there is money left to spend, running each prompt several times is a strong use of it. One run can pass or fail through ordinary variation in model output, and repetition evens that out. The bookkeeping changes as well: a case tried three times with two successes is not collapsed into one verdict. These repeated runs are reps, and the outcome is written as "k of N reps passed".